A marketing-report generator checks for the finished report at the instant its agent stops working. Most runs succeed, but now and then the report is absent, and the job is marked as failed even though the agent wrote it.

This is a timing matter in Claude Managed Agents (beta). Files that the agent writes to `/mnt/session/outputs/` show up in the session-scoped Files API list shortly after writing finishes, which can be a few seconds after the session goes idle. The remedy is to wait briefly and list again. In Python:

```python
files = client.beta.files.list(
    scope_id="sesn_abc123",
    betas=["managed-agents-2026-04-01"],
)
```

Here `scope_id` is the session ID. If the expected filename is missing, the generator should repeat the call after a short delay. Once the report appears in the list, its upload is complete, so it can be downloaded.